# From code to endpoint: a stage-by-stage view of four Claude Marketplace products

Software passes through recognizable stages, and four partner products announced on Claude Marketplace on November 4, 2026 line up with different ones. Claude Marketplace is where teams find partner tools and services for Claude. The ordering here is a study aid, and the capabilities are as Anthropic described them.

**Stage 1, before code ships: Checkmarx One.** To find vulnerabilities in code, it combines two techniques, rules-based analysis and AI reasoning. Teams get help deciding which findings come first and fixing them ahead of release.

**Stage 2, when the app is built and running: Chainguard Harness.** An isolated microVM, a small virtual machine, is where this product builds an application from source. It then probes the live app for vulnerabilities that can be exploited. For vulnerabilities that are reproducible, it offers custom remediation recommendations, helping teams fix what Claude finds.

**Stage 3, deployment: Netlify Enterprise.** Apps, sites and agents are deployed to a global edge network, and every change comes with preview URLs. Teams need to configure no infrastructure to carry what they build with Claude from prototype to production. The product includes SSO (single sign-on), role-based access and audit logs.

**Stage 4, day-to-day operation: Tanium Cloud.** IT and security teams gain real-time visibility and control across their endpoints, the devices they manage. It helps them find and fix three kinds of problem: vulnerabilities, misconfigurations and missing patches.

In Anthropic's grouping, Checkmarx, Chainguard and Tanium belong to securing code and systems, and Netlify belongs to development infrastructure.